**`poll_event` delivery fields**

`poll_event` is one `type` of the `delivery` object in the Claude Compliance API's Retrieve remote session messages response, and it marks an event delivered to the session. The object has five fields: `type`, `authority`, `event_kind`, `sender` and `sent_at`. `authority` is `human_other`, `human_principal`, `peer_agent`, `world_event` or null. It records how the session treats the event and does not say who sent it. `event_kind` is a string or null that names the kind of event, for example `slack_message`.

```json
"delivery": {
  "authority": "human_other",
  "event_kind": "event_kind",
  "sender": {
    "type": "slack_user",
    "user_id": "user_id"
  },
  "sent_at": "sent_at",
  "type": "poll_event"
}
```